Dana is writing a client that shows whatever an MCP server sends back, and her switch statement only handles plain text. She wants the complete list of shapes she has to expect, so that nothing falls through to a blank panel.

The Model Context Protocol (MCP) schema, version 2026-07-28, answers this with `ContentBlock`, a union of exactly five types: `TextContent`, `ImageContent`, `AudioContent`, `ResourceLink` and `EmbeddedResource`. Each one carries a literal `type` field, so Dana can branch on it:

| Type | `type` value |
|---|---|
| `TextContent` | `"text"` |
| `ImageContent` | `"image"` |
| `AudioContent` | `"audio"` |
| `ResourceLink` | `"resource_link"` |
| `EmbeddedResource` | `"resource"` |

The last two values are easy to mix up. A link to a resource uses `"resource_link"`, while embedded resource contents use the shorter `"resource"`.